Lena trains new hires at an accounting firm and is writing a handout on what Claude can look up in clients' Ramp data. She wants the exact names that staff may run into.

The NumbersGame Ramp plugin, which lets accounting firms read a client's Ramp business in Claude, lists 16 tools. Six of them are:

```
list_ramp_businesses
list_ramp_entities
ramp_find_unsynced_bills
ramp_explain_unsynced
ramp_find_problems
ramp_spend_summary
```

For her handout, Lena can set these beside the questions that the plugin answers: which bills have not yet synced to QuickBooks or Xero and why, what looks wrong, and where the money went. The other ten tools are for searches and lookups. None of the 16 writes to Ramp, since the plugin never creates, approves, pays or changes anything there.